Style guidelines for a newsroom headline tool are sent to Claude as a system message. The tool's Java code wraps each guideline in the general block type before adding it, and with Java SDK v3 (API version `2026-10-21`) neither the wrapper nor the method name fits.

In v3 a system message has its own content class, `SystemMessageParam.Content`, and that is what `addSystemMessage` now takes (a `String` still works). Its blocks are `TextBlockParam`, not `ContentBlockParam`. Remove the wrapping and call `addSystemMessageOfBlocks`, where `textBlock` is a `TextBlockParam`:

```java
// v2
builder.addSystemMessageOfBlockParams(List.of(ContentBlockParam.ofText(textBlock)));

// v3
builder.addSystemMessageOfBlocks(List.of(textBlock));
```

Beta code uses a different block type, `BetaSystemMessageParam.Content.SystemMessageContentBlock`. It offers three factory methods: `ofText`, `ofToolAddition`, and `ofToolRemoval`.